`zoom-webhooks`, `zoom-websockets` and `zoom-rtms` are the skills that cover events and live media in the partner-built Zoom plugin for Claude, part of the anthropics/knowledge-work-plugins repository. According to the plugin's reference "Interview Answer: Routing with zoom-general", the `zoom-general` triage skill routes to them this way:

```
Event delivery -> zoom-webhooks or zoom-websockets
Live media/transcripts -> zoom-rtms
```

Event delivery has two possible targets, while live media and transcripts have one.